**Q: One of our files is indented with tabs. If a `str_replace` call from Claude's text editor tool has four spaces in `old_str` where the file has a tab, is that still a match?**

No. The `old_str` parameter, which holds the text to replace, must match the file exactly, and that includes whitespace and indentation. Four spaces and a tab are different text. The companion parameter `new_str` holds what goes in place of the matched text.

This `input` for `str_replace_based_edit_tool` fits a file whose loop line starts with four spaces:

```json
{
  "command": "str_replace",
  "path": "primes.py",
  "old_str": "    for num in range(2, limit + 1)",
  "new_str": "    for num in range(2, limit + 1):"
}
```

The leading spaces appear in both strings, so the indentation survives and the only change is the added colon.